According to Anthropic's 2026 Agentic Coding Trends Report, agents that work autonomously for extended periods will change the economics of software development. The report predicts that formerly non-viable projects will become feasible, and that technical debt which built up for years because no one had time for it will be systematically eliminated by agents working through backlogs. It also expects entrepreneurs to use agents to go from ideas to deployed applications in days instead of months.